A freelance bookbinder took on a new customer four months ago and has billed him twice. The second bill is now overdue. She wonders how anyone could judge what kind of payer he is from so little history.

In Anthropic's Small Business plugin, the invoice-chase skill scores each customer from QuickBooks payment history covering the last 12 months, and the score sets the tone of the reminder email. Scoring needs at least 3 invoices. With only two on record, her customer falls below that minimum and defaults to `occasionally-late`, the middle of the three scores, between `good-payer` and `repeat-late`. That score produces a Neutral reminder, a professional and factual follow-up that passes no judgment. Once he has 3 or more invoices on record, he meets the minimum for being scored on his payments.